**`CLAUDE_CODE_OVERLOADED_RETRY_BASE_DELAY_MS`**

`CLAUDE_CODE_OVERLOADED_RETRY_BASE_DELAY_MS` is an environment variable that Claude Code 2.1.292 added on October 6, 2026. It sets a longer base delay for the backoff, meaning the wait between attempts, that Claude Code applies when it retries an overloaded request. An overloaded request is one that failed with a 529 error, and that is the case the variable was introduced for.

```
CLAUDE_CODE_OVERLOADED_RETRY_BASE_DELAY_MS
```